**Q: If I disable Claude Code's background summaries, what changes? Any side effects I should know about?**

Claude Code then writes the summary at the moment the conversation compacts, instead of preparing it ahead of time. The feature you're disabling is precompute compaction, and you turn it off in a settings file:

```json
{
  "precomputeCompactionEnabled": false
}
```

In a terminal session you can also run `/config` and switch off the **Precompute compaction** row, if that row appears for you.

One side effect applies outside the terminal. With the key set to `false`, idle compaction also stops in the VS Code extension's chat panel and in the desktop app. Idle compaction is the feature that compacts a long conversation after you've stepped away from it.